**A newer upload adds an MCP server, and the list call does not show it**

Suppose a pinned plugin in a Claude Enterprise organization is served at a `contained` build, while a newer, unserved upload declares an MCP server. The Plugins API plugin object still reports `reach` and `content_scan` for the served build alone. The clue is that `latest_version_id` no longer matches `served_version_id`. On seeing that, list the plugin's versions and apply the flagging tests to the unserved ones. Those that match are fetched, like a flagged served version, from `GET /v1/organizations/plugins/{plugin_id}/versions/{version ID}/content`.